**Worked example: starting a deal with the GC AI plugin for Claude**

Suppose a lawyer who keeps a legal knowledge base in GC AI is beginning a new deal and has several contracts to work through. She would like to handle them from Claude. The steps below follow the plugin's listing in the Claude marketplace, at claude.com/marketplace/plugins/gc-ai.

First, she adds the GC AI plugin to Claude. It lets her upload documents, run review playbooks and ask questions grounded in her own files, with everything done as her, the user. The package brings a connector called Gc AI, whose destination is app.gc.ai, together with four components: ask, organize-matter, review-document and gc-ai-analyst.

Next, she gathers the contracts with organize-matter. A new deal is one of the situations that this component is meant for, alongside a new matter, a new case, or any set of files that a user wants kept and worked on together. It groups her documents into a GC AI project, also called a matter. The grouping affects what comes afterward, because later review and questions are scoped to that project.

Last, she decides to delegate the review itself and turns to gc-ai-analyst. This component autonomously carries a complete GC AI legal task from beginning to end. Running a review playbook, which is what she needs for the contracts, is one of the tasks that it covers; uploading documents and asking grounded questions are the others. When the run is finished, gc-ai-analyst reports back to her with cited findings.